An executive assistant is coordinating signatures on a licensing deal and wants to collect everything in advance so that nothing stalls. What should he have ready?

In its Configure Signing step, the /signature-request skill in Anthropic's Legal Productivity Plugin tells Claude to gather four kinds of detail. The first is the signers: who needs to sign, with names, emails and titles. The second is the signing order, either sequential (one after another) or parallel (no set sequence). The third is internal approval, meaning whether anyone needs to approve before the counterparty, the other side of the deal, signs. The fourth is the CC recipients, the people who should receive a copy of the executed document.

The assistant can prepare a list of signers with their details, a decision on order, the name of any internal approver and the copy list.